**Q: I came across something called `ai-readiness` in Anthropic's financial-services repo. What does it actually do?**

The `ai-readiness` skill, titled "Portfolio AI Readiness", belongs to the private-equity vertical plugin in Anthropic's GitHub repository anthropics/financial-services. Its job is to scan a private equity portfolio for the highest-leverage AI opportunities and rank where operating-partner time should be deployed. It ingests quarterly updates and financials across multiple portfolio companies, identifies quick wins at each company, and stacks those quick wins into a single ranked action list. Like everything in that repository, its output is draft work product for review by a qualified professional and does not constitute investment advice.